**I'm confused about the lifecycle of `remaining` with Claude task budgets. If it goes in every call, shouldn't the number change every call too?**

Sending it and recomputing it are separate matters. After your client compacts the history, include `task_budget.remaining` in each later request, not just the one that follows the compaction. Its value, however, stays fixed until you replace the history again. If you compact before request 10 and again before request 25, requests 10 through 24 carry the same number, and request 25 gets a new one. Lowering `remaining` while resending full history makes the countdown fall too fast, so Claude finishes earlier than the budget allows. Task budgets are a Claude API beta enabled by the `task-budgets-2026-03-13` header.